**The `max_tokens` stop reason during a streamed tool call**

`max_tokens` is both a request parameter of the Claude Messages API and a stop reason, the value that reports why a response ended. A streamed response can stop at `max_tokens` in the middle of a tool parameter, leaving the accumulated input incomplete. A client using fine-grained tool streaming checks the stop reason and chooses between two responses: retry the request with a higher `max_tokens`, or repair the partial input it has collected.